Keeping imports limited to approved sources depends on knowing which component packages a given project has been assigned. That assignment is what a package definition records. Package definitions are supplied to Claude by Tseha (Tseha.io), and the claim that imports will then always come from approved sources is made in Tseha's own Claude marketplace listing.